After watching the framework video in Claude Academy's AI Fluency for Students course, a peer tutor named Amara can list the four competencies: Delegation, Description, Discernment and Diligence. She wants to go further, with more depth on each one and hands-on practice before she works with her tutees, and she has been replaying the video hoping to find it.

Replaying won't supply that depth, because the 4D Framework lesson in AI Fluency for Students is only an introduction to the AI Fluency Framework. The full breakdown of the framework and many practical exercises are in a separate course, "AI Fluency: Framework and foundations". Amara should take that course for the detailed treatment and the practice material, and use the student course's lesson as her overview of how the four Ds fit together.